**A chronological history across sessions in Cowork Memory**

A user who asks "what changed recently" or "what have we done this week" wants events laid out over time. The Cowork Memory plugin answers these requests, and others like "give me a history", with a report in chronological order that covers what happened across Cowork sessions. Generating that report is the job of the plugin's `timeline-report` skill.